A sailing club's race-handicap script runs in Ruby against a Claude model that predates Opus 4.6 and Sonnet 4.6. Its author wants Claude to reason before answering and pencils in an allowance of 500 tokens for that, inside a request whose `max_tokens` is 4000.

On these older models the Claude API uses manual extended thinking, where the request names a token budget: `thinking: { type: "enabled", budget_tokens: N }`. Two limits apply. `N` must be at least 1024, so 500 is too small, and `N` must be less than `max_tokens`, so 4000 or more would be too large here.

```ruby
message = client.messages.create(
  model: older_model,
  max_tokens: 4000,
  thinking: { type: "enabled", budget_tokens: 1024 },
  messages: [{ role: "user", content: "Work out corrected times for these boats." }]
)
```

The shape doesn't carry forward: `budget_tokens` is deprecated on Opus 4.6 and Sonnet 4.6 and returns a 400 on Opus 4.7+, Sonnet 5+ and Fable / Mythos 5/5.1/5.2.